At a print shop, Claude turns customers' emailed requests into job tickets. The developer's test run shows zero dollars in the cost column, and a colleague suggests adding a footnote and sending the table anyway, since the quality scores seem fine.

A footnote is the wrong response. In an eval of a Claude app, the `/claude-api build-eval` workflow treats a zero in a column that should never be zero, such as `cost_usd`, as a bug in the runner, the script that executes each case and records its metrics. It is not a result, and the output should not be presented.

Three causes are likely. A field name may be mismatched, a lookup may have failed silently, or a default value may have papered over an exception. The developer checks the runner for each of these and fixes it before showing any numbers.